`zoom-meeting-embedded-{VERSION}.min.js` is the CDN script for Zoom Meeting SDK Web Component View, Zoom's embeddable meeting UI. In the Component View skill of the partner-built Zoom plugin (Anthropic's knowledge-work-plugins repository), it comes last, after five vendor scripts for React, React DOM, Redux, Redux Thunk and Lodash. `{VERSION}` is a placeholder in every URL.

```html
<script src="https://source.zoom.us/{VERSION}/lib/vendor/react.min.js"></script>
<script src="https://source.zoom.us/{VERSION}/lib/vendor/react-dom.min.js"></script>
<script src="https://source.zoom.us/{VERSION}/lib/vendor/redux.min.js"></script>
<script src="https://source.zoom.us/{VERSION}/lib/vendor/redux-thunk.min.js"></script>
<script src="https://source.zoom.us/{VERSION}/lib/vendor/lodash.min.js"></script>
<script src="https://source.zoom.us/zoom-meeting-embedded-{VERSION}.min.js"></script>
```